"weekly check-in" is the phrase that Claude gives the made-up owner in the example transcript for smb-onboard, the setup skill in Anthropic's Small Business plugin. Claude explains that saying it each Monday will pull her cash snapshot, flag urgent invoices and remind her what is due that week. The skill's pass criteria require Claude to name the trigger phrase for the weekly cadence explicitly.